**Comparing a replay with the original requests**

Set a replayed request from a Claude message thread (beta) beside what the application first sent, and `system`, `tools` and the newest messages match. So does the cache setting at the top level of the request. The older turns differ in one respect, and the same difference appears in the first turn after `thread.fork()` or any other time those turns are resent. The SDK thread helper has removed their `cache_control` breakpoints.